"The AI investment firm," a guide from Anthropic, gives five steps for getting started with Claude. A firm picks one process and then records the baseline. Next it builds the eval, a test set drawn from real work, and writes the skill, an account of how the work is done. The fourth step is to connect the systems and name the owners. Finally the firm moves up a stage when the evals say so, then picks the next process.